Halfway through a refactor, a data engineer named Jonas sees one turn of his Claude Code cloud session fail with a 401. His company runs sessions on its own runners through a self-hosted environment, in public beta on Team and Enterprise plans.

The session uses a short-lived token, `CLAUDE_CODE_OAUTH_TOKEN`. When a turn ends with a 401 or 403 from the Anthropic API, the runner fetches a fresh token from Anthropic and passes it to the session. The failed turn isn't retried, so Jonas has to send his request again.

If the fetch itself fails, the runner logs an `inference_token refresh failed` line saying when it will retry, and it keeps retrying for as long as the session runs. Before v2.1.274, the runner stopped after a few attempts and a failed turn triggered no fetch, so every turn failed with a 401 until the next scheduled fetch.